**Q: Plain `allowed-tools: Bash` is the correct way to give a Claude Code slash command shell access, isn't it?**

Not according to the frontmatter reference in the plugin-dev plugin's command-development skill, which lists it as an incorrect tool specification because the command filter is missing. The fix is the `Bash(git:*)` format, where the part in parentheses limits which commands Bash may run:

```yaml
allowed-tools: Bash(git:*)
```

It is one of three common frontmatter errors the reference names. Another is invalid YAML syntax, such as a missing closing quote, and the fix is to validate the YAML. The last is an invalid model name such as `model: gpt4`, which is not a valid Claude model; use `sonnet`, `opus` or `haiku` instead.